Asking an advisor to approve a portfolio save makes no sense when there is nothing to save, which is the situation after a portfolio analytics platform refuses the security search or answers it with an error. Without resolutions, none of the holdings can be keyed. The rule is to skip the save request entirely, including any version deferred until the search recovers, to treat the event like a write that failed, and to give the failed search in the closing message as why the prep has no analytics. Claude receives this instruction from the `/pre-meeting` skill in Claude for Financial Advisors.